**Q: I run Claude Code in a throwaway VM with `bypassPermissions`, which I thought allowed absolutely everything. Yet Claude tried `Remove-Item` on `C:\Users` through the PowerShell tool and got refused, and I wasn't even asked. Is that a bug?**

That's intended. `bypassPermissions` mode runs nearly everything without prompts, but it has exceptions, and this is one. Claude Code denies PowerShell `Remove-Item` against a system path in all permission modes, `bypassPermissions` included, and it shows you no prompt first. A system path means the filesystem root or one of its top-level directories, a drive root or one of its top-level directories, or your home directory. `C:\Users` sits directly under the drive root `C:\`, so it qualifies. Switching to another permission mode won't change the outcome.